Telling Claude a single time where an organization's things live is the point of one nonprofit example on Claude Academy. The person in it is an operations lead with little experience of Claude, and her request is that Claude learn where everything in her organization is kept. The example is titled "Teach Claude where your nonprofit keeps everything".